Appointment reminders at a veterinary clinic chain go out from a C# program, and its developer has been asked to have Claude word them more warmly. Her first plan is to assemble the HTTP requests and parse the JSON replies by hand.

The Anthropic C# SDK makes that plumbing unnecessary. It is a library that gives C# applications on .NET convenient access to the Claude API, and it also offers `IChatClient` integration. NuGet distributes it under the package name `Anthropic`, and one command adds it to a project:

```bash
dotnet add package Anthropic
```

She has a single compatibility check to make first: the library requires .NET Standard 2.0 or later. She should also install version 10 or newer, because the `Anthropic` package is the official SDK only as of version 10+.